A computer science student named Tomasz pastes the Claude Code install line into a terminal on his Windows desktop and gets back `'irm' is not recognized`. He wonders whether he needs to install some other tool first. The message actually means he is in CMD, the Command Prompt, while the line he pasted is the PowerShell installer.

He has two ways forward. He can search for "PowerShell" in the Start menu, open it, and run the same command there:

```powershell
irm https://claude.ai/install.ps1 | iex
```

Or he can keep the CMD window open and use the Claude Code installer made for CMD:

```batch
curl -fsSL https://claude.ai/install.cmd -o install.cmd && install.cmd && del install.cmd
```

Afterward, opening a new terminal and running `claude --version` shows whether the install worked.